Too many calls and too much text are separate problems for the Messages API advisor tool (beta), and each has its own code. If the transcript that the advisor model must read is bigger than that model's context window, the executor model receives `prompt_too_long`. If the executor instead keeps asking for advice after the turn has reached the number set in the tool's `max_uses` parameter, each additional call in that turn comes back with `max_uses_exceeded`.